A mechanical engineer wants a dozen versions of a bracket she has already modelled. Across the building, an estimator is pricing a housing that closely resembles one the shop quoted before. Both want to reuse an existing model without damaging it.

Anthropic's Claude for Manufacturing plugin serves both with one mechanism, defined in `adapt-prior-model.md` under the `design-space-explore` skill: open an existing CAD model, change some of its driving parameters, and keep the result in a new document. The starting model is never written to.

For the engineer, `design-space-explore` step 4 calls it once per variant, from her base model, with parameters and values taken from the variant plan. For the estimator, `rfq-to-quote` step 7 path B calls it once per quote line, from a different prior part's model that the customer or estimator named, with the changed parameters taken from the customer's drawing.